Two siblings build a genealogy app in Go that uses Claude to draft family stories. One keeps a key exported in her shell, while the other signed in through a command-line tool and has no key variable set. They wonder whether each needs different startup code.

One line serves both of them. In the Claude API Go SDK, calling the client constructor with no arguments resolves credentials from the environment:

```go
client := anthropic.NewClient()
```

Any of three sources can supply them: the `ANTHROPIC_API_KEY` environment variable, the `ANTHROPIC_AUTH_TOKEN` environment variable, or a profile from `ant auth login`. The sister's exported `ANTHROPIC_API_KEY` is the first case, and her brother's `ant auth login` profile is the third. This argument-free form is also the preferred one for local development, and it keeps the key out of the code.